**My pipeline already has an identity in Okta. Can it use that to call the Claude API?**

Yes. Okta can act as the workload identity provider for Workload Identity Federation (WIF) with the Claude API. You represent the pipeline as an Okta service application, and Okta issues it OIDC access tokens through the OAuth 2.0 `client_credentials` grant.

The flow has three steps. First, the workload authenticates to Okta, typically with `private_key_jwt`, which means you store no shared secret. Second, Okta returns a signed JSON Web Token (JWT). Third, the workload exchanges that JWT with Anthropic and receives a short-lived access token for the Claude API.

The JWT must come from an Okta custom authorization server, and the built-in `default` server qualifies.